Ten minutes after an insurance brokerage's help desk signs an employee out of Claude because her laptop was stolen, a fresh session appears on her account. The automation ended her Claude sessions first and left the company's single sign-on for a later ticket.

The order was backwards. When a Claude Enterprise member's device is lost or stolen, the first step happens in the identity provider, the service that handles company sign-in: sign the person out there, or disable their account there. Otherwise, whoever holds the device can sign in to Claude again through that device's identity provider session or through the person's mailbox.

Only after that should the automation sign the member out of Claude, either with the Admin API's `POST /v1/organizations/users/{user_id}/sign_out` (in beta) or through an owner using **Sign out everywhere** on the Members page of claude.ai organization settings.